Running `/install-github-app` in Claude Code on a repository that has its own `claude.yml` workflow file changes what setup displays: rather than the list of workflows, you see a prompt about updating. If you want that file for the Claude Code GitHub Action left as it is, leave out the pull request step at the end and, at the prompt, select **Skip workflow update (configure secrets only)**.